**Where does the cease-desist skill in claude-for-legal get my firm's enforcement settings from?**

In Anthropic's claude-for-legal GitHub repository, the cease-desist skill of the ip-legal plugin loads the practice profile stored at this path:

```
~/.claude/plugins/config/claude-for-legal/ip-legal/CLAUDE.md
```

It reads four sections of that file. `## Enforcement posture` supplies the posture, the triggers for sending a cease-and-desist letter (C&D), the soft-letter criteria, the approval matrix and the automatic escalations. `## IP practice profile` gives the practice area mix, registered jurisdictions and outside counsel roster. `## Outputs` covers the work-product header and role. `## Who's using this` says whether the user is a lawyer or a non-lawyer.